# Specifying a Pre-Send Check for Claude `tool_result` Blocks in Python

A tool loop for the Claude API can catch malformed results before it sends a request. This specification covers a loop that uses async tools, where a slow call is answered with `status: "running"` and finished later, on a model that supports them. The loop produces `content` as strings for errors.

```python
def check_result(block, tool_name, custom_tool_names):
    status = block.get("status")
    if "status" in block:
        assert status in ("running", "completed", "failed")
        assert "is_error" not in block
    if status == "failed" or block.get("is_error") is True:
        assert isinstance(block.get("content"), str) and block["content"]
    if status == "running":
        assert tool_name in custom_tool_names
```

**Allowed values.** `running`, `completed`, and `failed` are the full set. `completed` says that the call has ended, which a block with neither `status` nor `is_error` says too. `failed` says that it ended with an error.

**Mutual exclusion.** The check tests for the presence of `is_error`, because the values don't matter. Even `"status": "completed"` next to `"is_error": false` is disallowed.

**Error content.** `status: "failed"` is another way to write `is_error: true`, and both need non-empty text.

**Eligibility.** Build `custom_tool_names` from the request that is about to be sent. Only a call to a custom tool that this request defines can be async, so a tool that has been dropped from the request no longer qualifies.

The function leaves two exclusions for the loop to handle:

- A call that came from Claude's code through programmatic tool calling can't be async, even for a custom tool.
- A call whose result includes `tool_reference` blocks can't be async. Send those blocks in a single final result, as the call's first result, after the tool finishes.